An edtech company caches Claude's configuration for each course-team Slack channel and refreshes an entry only when its last-changed time advances. A developer notices stale entries on an internal status page after two kinds of edits.

In the Claude Tag API (beta, Claude Enterprise organizations only), that time is the channel's `updated_at` field, and two changes can leave it where it was. First, attaching a Claude Tag Bundle to a channel, or detaching one, doesn't move the field by itself. Second, the field might stay put when a person changes the reply mode of a channel that is shared across workspaces of a Slack Enterprise Grid.

For Bundles, the cache should track attachments by checking where each Bundle is attached. For those shared Grid channels, it shouldn't take an unchanged `updated_at` as evidence that the reply mode is the same.